To refuse a tool call from a permission callback in the Python Agent SDK, give a reason, and choose whether the current execution is interrupted as well, have the `can_use_tool` callback (the function that replaces the interactive permission prompt) return a `PermissionResultDeny`. The reason goes in `message`, a `str` whose default is `""`. Interrupting is requested through `interrupt`, a `bool` that stays `False` unless set. The remaining field, `behavior`, accepts only `"deny"`, so it can be left at its default.

```python
async def can_use_tool(tool_name, input_data, context):
    return PermissionResultDeny(
        message="This tool call is not permitted",
        interrupt=True,
    )
```